Verification access is what a cloud admin grants Anthropic during linking, such as the `AnthropicVerification` role in AWS or the Reader role on an Azure subscription. The link doesn't depend on keeping it: take the access away, and Anthropic's Verification Portal still treats the cloud account as linked. One capability is lost for an AWS account or a Google Cloud project, which can't be refreshed as a linked account until you grant the access again.